**Briefing: Gumloop and how its Claude usage can be billed**

*What it is.* Gumloop is listed on the Claude Marketplace as an AI agent platform and carries the tag "Powered by Claude". The listing presents it as a way to build, share, optimize and control AI agents across a company.

*How its agents operate.* The listing describes the agents as "Always on and proactive". They can run in the cloud, started either by a schedule or by something happening in a user's apps. Users can also bring them into team chats and channels.

*The billing option.* Gumloop supports linked billing, which is in beta. The term refers to connecting a customer's Claude Platform organization in Gumloop so that Anthropic bills the customer for the Claude usage there. One condition applies at the start: the organization can be linked if Anthropic bills it directly.

*Ways to pay.* After linking, the customer can draw on an existing Anthropic commitment or pay as you go.

*Limits to note.* Two cautions accompany the arrangement. First, some credits can't be used. Second, any subscription that Gumloop charges is billed separately from the Claude usage that Anthropic bills.

*Summary for a budget owner.* With linked billing in place, the cost can have two parts. Anthropic bills for the Claude usage in Gumloop, and any Gumloop subscription is billed on its own.